**`user.tool_confirmation` for custom tools**

`user.tool_confirmation` serves custom tools as well as other tools in Claude Managed Agents (beta). It applies whenever an `agent.custom_tool_use` event arrives with `evaluated_permission` equal to `ask`. Allowing the call is only the first step, because your client then executes the tool and reports its output. In this Python example, `call_tool` is your own function:

```python
client.beta.sessions.events.send(
    session.id,
    events=[
        {
            "type": "user.tool_confirmation",
            "tool_use_id": event.id,
            "result": "allow",
        },
    ],
)
client.beta.sessions.events.send(
    session.id,
    events=[
        {
            "type": "user.custom_tool_result",
            "custom_tool_use_id": event.id,
            "content": [
                {"type": "text", "text": call_tool(event.name, event.input)}
            ],
        },
    ],
)
```